A user looking in the Claude marketplace for a real-time financial news feed with global coverage will find one under the name MT Newswires. The tagline on its plugin page reads "Trusted real-time global financial news provider," which is how MT Newswires presents itself. An "Add to Claude" link on the same page is the entry point for adding the plugin.